**An agent needs to push about 3 GiB of generated assets in one go. Will a default self-hosted Claude Managed Agents server carry that?**

Not with defaults. A single push can send at most `2147483648` bytes (2 GiB), set by `git.max_push_bytes` (`CMA_GIT__MAX_PUSH_BYTES`). Raise that value for a 3 GiB push; the lowest it accepts is `1048576`.

A separate setting governs parallelism: `git.max_concurrent_transfers` (`CMA_GIT__MAX_CONCURRENT_TRANSFERS`) is the most Git requests that one server carries at the same moment. It defaults to `32` and can go as low as `1`. That cap is counted per server, whereas the byte cap is counted per push.